SPIFFE ID templates that you customize in Idira Secure Workload Access (SWA) change how you build the Workload Identity Federation rule for the Claude API. Work out the ID that the template should generate for your workload and create the rule with it. Afterwards, decode a JWT-SVID, the short-lived JWT in which SWA delivers the ID, and check its claims to confirm that the ID is what you expected.